Two settings on the same Slack channel can combine with their parent workspace in unlike ways. Instructions written for the channel are added to the ones the workspace holds, whereas Claude can be on in that channel even though the workspace has it off. The reason is that every setting follows its own inheritance rule. These rules operate on the Claude Tag hierarchy, in which a channel inherits from its workspace and a workspace inherits from the Slack defaults in claude.ai. Claude Tag is Claude as a Slack teammate; its API is a Claude Enterprise beta.